**Where's the worktree toggle in Claude Desktop's Code tab? Can't find it.**

Its position depends on which layout you have. The **Worktree** control runs a session in an isolated Git copy of the project, and you set it before the session starts.

- **Current layout:** look for **Worktree** in the row under the prompt box.
- **Earlier layout:** select the **worktree** checkbox, which sits beside the branch name above the prompt box.
- **Third-party provider, with the prompt box not in the middle of the window:** if the row shows the project folder control but no **Worktree**, click the project folder control and turn on **Worktree** there.

A prompt box in the middle of the window is a separate case, where the option is normally in the **Runs on** menu.